The first test call from a brand-new staff account doesn't go through, and the developer at a vendor of Claude-powered warehouse inventory software is puzzled, because the account that serves customers has been sending requests for months.

The new account is an internal organization: the separate organization for a company's own staff use of Claude, which a company offering Enterprise Frontier Safeguards (EFS, in beta) to its customers can create in the Verification Portal (https://portal.anthropic.com). An organization created there needs its own credits or a contract before it can send any request to Claude.

The fix is to give the internal organization credits or a contract first and then retry. If the portal said that it copies zero data retention (ZDR) to the new organization, also wait until Legacy ZDR is on there, because requests sent earlier are retained.